**Q: Who's in charge of the MCP Enterprise Interest Group? Is there a single chair?**

Two facilitators lead it rather than one chair. The charter of the Model Context Protocol (MCP) Enterprise Interest Group, first filed on 2026-04-13, names Raghu Chandra (Independent, @raghu-chandra-mcp on GitHub) and Yannj_Fr (MCPApps Builders, @yannj-fr on GitHub). Each holds the Facilitator role for a term of 6 months. Among their responsibilities is packaging the recommendations that participants approve and delivering them to the relevant Working Group or Interest Group.